Server-managed settings and a Claude apps gateway's `code` settings affect which hooks run in Code sessions of Claude Desktop on 3P. When Code sessions receive either kind of settings, they follow those settings by default. An administrator who deploys hooks through the `hooks` key of Claude Code managed settings on each device must therefore add the same hooks to the server-managed or gateway settings too.